A shorter prompt gives a Claude model fewer tokens to process, but a prompt cut until it is unclear creates a different problem. The model does not have context on the use case and might fail to infer what the developer meant. When shortening Claude API prompts for speed, the material to remove is redundancy and needless detail. Anthropic sums up this approach as "be clear but concise."